`reconnect`, `enable`, and `disable` are subcommands of `/mcp` that work from both the Claude mobile app and the web over Claude Code Remote Control, provided the session runs in an interactive terminal. Given no server name, `/mcp reconnect` retries every MCP server that has failed or needs authentication:

```text
/mcp reconnect
```